**Keeping Claude from invoking a connector tool**

To stop Claude from calling a particular tool, a user can switch that tool off. Suppose a custom connector's remote MCP server offers a tool that deletes data in a connected application, while the conversation at hand only involves reading. The deleting tool has no relevance to that chat and can be disabled, as can any other tool the user prefers Claude not invoke. The place to do it is the "Search and tools" menu.